Of the nine Asia Pacific regions where Claude in Amazon Bedrock serves the Messages API, five offer only the Global endpoint type with its dynamic routing across all available regions: Jakarta (`ap-southeast-3`), Singapore (`ap-southeast-1`), Hyderabad (`ap-south-2`), Mumbai (`ap-south-1`), and Seoul (`ap-northeast-2`). The remaining four add a geography-level inference profile to Global. For Melbourne (`ap-southeast-4`) and Sydney (`ap-southeast-2`) it is AU, and for Osaka (`ap-northeast-3`) and Tokyo (`ap-northeast-1`) it is JP.